**Claude is switched off for our whole Slack workspace. Can I turn it on in just one channel?**

Yes. The Claude Tag `enabled` setting controls whether Claude is on, and `true` on a Slack channel turns Claude on there even when the channel's workspace stores `false`. You can send it when you set the channel up with the beta Claude API endpoint `POST /v1/organizations/claude_tag/slack_channels`:

```json
{
  "slack": { "channel_id": "C0456EFGH", "workspace_id": "T0123ABCD" },
  "settings": { "enabled": true }
}
```

Sending null for `enabled` clears the channel's value. The nearest settings level that does set `enabled` then decides whether Claude is on.